**Starting the agent on the Canopy build**

To set the agent building the Canopy demo app, a user first needs a GitHub issue. It is created with `gh issue create`, carries the title "[MVP] Canopy Build", and has the body "Build the Canopy app as specified in BUILD_PLAN.md." A rocket reaction is then added to that new issue. The last action passes the issue number to a workflow:

```bash
gh workflow run "Agent Builder" --repo KBB99/riv2025-long-horizon-coding-agent-demo -f issue_number=<ISSUE_NUM>
```

That order of steps appears in the CLAUDE.md of riv2025-long-horizon-coding-agent-demo, Anthropic's archived repository from the AWS re:Invent 2025 demo.